A car dealership group writes vehicle listings with Claude Opus 5.5 through Microsoft Foundry. A new hire pastes in a snippet from a tutorial to make the listings generate more quickly, adding `speed: "fast"` to requests aimed at the existing `claude-opus-5-5` deployment. Every one of those requests comes back as an error, and she wonders whether the model lacks the option.

Claude Opus 5.5 does support fast mode, the premium-priced setting with up to 2.5x higher output tokens per second. The rejection comes from the deployment. On Claude in Microsoft Foundry, a deployment returns an error for any `speed` value it does not support, even when the model itself supports that speed, and a `claude-opus-5-5` deployment rejects `"fast"`.

The repair has two parts: send the requests to a `claude-opus-5-5-fast` deployment, and remove `speed` from them, since the deployment sets the speed.